Cache writes can repeat within one Resumable Messages turn for two reasons tied to long output. Resumable Messages is the beta feature that continues a paused Claude turn with a resuming request. First, a 5-minute prompt cache may expire while a long response is being generated, so the resuming request writes the prompt to the cache again. Second, the earlier output enlarges the prompt and may leave the last cache write outside prompt caching's lookback window, which causes another write.